**The `PermissionRequest` hook in Claude Code**

`PermissionRequest` is a hook in Claude Code, Anthropic's agentic coding tool, that automatically approves or denies tool permission requests using custom logic. It was added in version 2.0.45. Version 2.0.54 extended it, enabling `PermissionRequest` hooks to process "always allow" suggestions and to apply permission updates.